**The Webhook Server example in `build-zoom-rest-api-app`**

`examples/webhook-server.md` is the Webhook Server example of the `build-zoom-rest-api-app` skill, a Zoom REST API reference in the partner-built Zoom plugin for Claude (repository anthropics/knowledge-work-plugins). It covers CRC validation and the signature check for a server that receives real-time Zoom events. The skill's Quick Reference links to this file under the symptom "Webhooks not arriving", with the note "CRC validation required".